**Q: I typed my first question into the Kotlin MCP client from the tutorial and it has been sitting there for maybe 20 seconds. Is it frozen? Should I kill it and start over?**

Let it run. The first response from the Model Context Protocol (MCP) Kotlin tutorial client might take up to 30 seconds, so a 20-second wait is normal. During that time the MCP server initializes, Claude processes your query, and any requested tools are executed. Don't interrupt the process during this initial waiting period. The queries that you send after the first one are typically answered faster.